A concert-ticketing support bot builds its JSON request bodies by hand. Its developer wants to send the fan's history once, then only follow-ups, and needs to know what each body should contain.

On the Claude Messages API, message threads (beta, header `message-threads-2026-08-12`) use a `thread` parameter with two forms. The create form goes on a request that holds the full conversation along with `system` and `tools`:

```json
"thread": {"type": "create"}
```

The continue form goes on a request that holds only the messages since the previous response, and it names that response:

```json
"thread": {"type": "continue", "previous_message_id": "<previous id>"}
```

When a fan first asks about a seat swap, the bot sends the create form. When the fan adds a row number, the bot sends that one message with the continue form, leaving out `system` and `tools`. If the thread is gone, the bot sends a new create request.